**Q: I'm building a side panel that shows meeting details: topic, join link, who's in the room, whether it's being recorded. Which Zoom Apps SDK calls give me each piece?**

The Context APIs of the Zoom Apps SDK (`@zoom/appssdk`) split that information across several methods, as listed in the API reference of the Zoom plugin for Claude. `getMeetingContext()` has the ID, topic and status. `getMeetingUUID()` and `getMeetingJoinUrl()` each return one value. `getMeetingParticipants()` returns the roster, and `getRecordingContext()` reports cloud and local recording status separately.

```javascript
const context = await zoomSdk.getMeetingContext();
// { meetingID, meetingTopic, meetingStatus }
const { meetingUUID } = await zoomSdk.getMeetingUUID();
const { joinUrl } = await zoomSdk.getMeetingJoinUrl();
const { participants } = await zoomSdk.getMeetingParticipants();
// [{ participantId, participantUUID, screenName, role }]
const recording = await zoomSdk.getRecordingContext();
// { cloudRecordingStatus, localRecordingStatus }
```

Each participant entry carries both a `participantId` and a `participantUUID`, along with `screenName` and `role`.